**How do I route Claude traffic for a customer who turns out to be ineligible for EFS?**

Send it through a separate workspace that has Enterprise Frontier Safeguards (EFS) turned off. An ineligible customer doesn't get EFS through you. Because EFS applies to every request in a workspace that has it on, their requests can't share that workspace with your eligible customers.

A company that holds the key and bucket and serves both kinds of customer therefore runs at least two workspaces. Eligible customers' requests go to the one with EFS on, each carrying a user profile ID that identifies the customer. Requests from customers who aren't eligible go to the one with EFS off. Offering EFS to your customers is in beta and needs Anthropic's approval.